**The `status` field of a `BetaAcademyEnrollment`**

`status` shows how far a member got in a Claude Academy course, in the `BetaAcademyEnrollment` objects from the Claude API's beta List Academy Enrollments endpoint. It is an object with four variants:

- Type `enrolled`: the member has enrolled.
- Type `in_progress`: the member has started a lesson.
- `BetaAcademyEnrollmentCompletedStatus`: the member has completed the course.
- Type `withdrawn`: the member has withdrawn from the course.

Treat an unrecognized `type` as not completed. The endpoint is limited to Claude Enterprise organizations without HIPAA readiness enabled and excludes Claude Platform (Claude Console) organizations.

```json
"status": {
  "type": "enrolled"
}
```